To size a screenshot for Claude computer use without distorting it, Anthropic's May 13, 2026 example starts from the aspect ratio and the pixel budget:

```python
aspect = native_w / native_h
h_from_pixels = math.sqrt(MAX_PIXELS / aspect)
w_from_pixels = h_from_pixels * aspect
```

The longer edge is then capped at `MAX_LONG_EDGE`, both dimensions are limited to the native size so nothing is upscaled, and the result is `int(w), int(h)`. `MAX_LONG_EDGE` is 1568 and `MAX_PIXELS` is `1_150_000` on the Claude 4.6 family, while Claude Opus 4.7 allows 2576 and 3.75 MP. These steps make up the Python function `compute_max_api_fit(native_w, native_h)`.